**Worked example: attributing a Bedrock request with the Python SDK**

Suppose a company runs a writing assistant for business customers on Claude in Amazon Bedrock (`bedrock-mantle`), an endpoint that supports user profiles. A user profile represents one end customer, and its ID attributes a request to that customer. The company has already created a profile in its Claude API organization and linked its AWS account to that organization, as Bedrock requires for every account that sends profile IDs.

The call uses the latest `bedrock-mantle` client in the Python SDK:

```python
from anthropic import AnthropicBedrockMantle

client = AnthropicBedrockMantle(aws_region="us-east-1")

message = client.messages.create(
    model="anthropic.claude-opus-5-5",
    max_tokens=1024,
    messages=[{"role": "user", "content": "Hello, Claude"}],
    user_profile_id="uprof_011CZkZCu8hGbp5mYRQgUmz9",
)

print(message)
```

`AnthropicBedrockMantle` takes the `user_profile_id` argument and writes it into a top-level `user_profile_id` field of the request body. That placement matters because Bedrock never reads the `anthropic-user-profile-id` header. Had the company used the SDK client for the Claude API, the ID would have gone into that header and the request would not have been attributed.

The Claude API organization's credentials play no part in this call. They serve only to manage the profiles, and the request to Claude uses the company's AWS credentials.

The example's model, `anthropic.claude-opus-5-5`, accepts a profile ID. On Bedrock the one model that doesn't is Claude Opus 4.1, so a request to that model should omit the argument.